# Questions and answers: audio and video problems in Zoom web integrations

The answers here come from "SDK Logs & Troubleshooting", a reference in the Zoom plugin in Anthropic's knowledge-work-plugins repository.

**Why might a participant have no sound or picture?**
Denied permission is the possible cause listed for both. Ask for microphone or camera permission before the join.

**How can devices and permissions be checked in the browser?**
List the devices, filter for `audioinput` and `videoinput`, and then read the `state` of each permission:

```javascript
const devices = await navigator.mediaDevices.enumerateDevices();
console.log('Audio inputs:', devices.filter(d => d.kind === 'audioinput'));
console.log('Video inputs:', devices.filter(d => d.kind === 'videoinput'));

const micPermission = await navigator.permissions.query({ name: 'microphone' });
const camPermission = await navigator.permissions.query({ name: 'camera' });
console.log('Mic:', micPermission.state);
console.log('Cam:', camPermission.state);
```

**What if the video works but scales down?**
The container may be undersized. 720p calls for one of at least 1280x720.

**What does a SharedArrayBuffer error point to?**
It may mean that headers are missing, in which case COOP/COEP headers should be added to the server.

**What if the join itself is failing?**
Enable verbose logging, log the signature and meeting number, and pass `success` and `error` callbacks to `client.join`.

**What does Zoom support need if none of this helps?**
It needs the Web Tracking ID, which the reference describes as essential for investigating Web SDK issues. The ID is the `x-zm-trackingid` response header, visible in the DevTools Network tab on the `lsdk?topic...` request for Video SDK Web or the `info?meetingNumber...` request for Meeting SDK Web. Send it with the relevant logs in a ticket at https://devsupport.zoom.us/ or a Developer Forum post at https://devforum.zoom.us/.